At a logistics startup, a developer is mapping the code that decides shipping prices, an automated agent that handles orders, and a job that processes incoming batches. She wants these decision-making parts colored alike in a diagram on a light background.

The code-map template of Anthropic's Playground plugin, which describes interactive architecture diagrams built as self-contained HTML files, has a layer for this kind of code. A layer is a logical group of components that share a color. In the light-theme palette, the Agent/Logic layer covers business logic, agents and processors, and its node fill is #dcfce7 (green-100).

Her pricing rules count as business logic, the order handler is an agent, and the batch job is a processor. All three nodes take `'#dcfce7'` in their `color` field and appear together in green.